**Q: In my Python tool loop I store only Claude's tool calls and drop the blank thinking blocks. Harmless cleanup?**

No. With adaptive thinking (`thinking={"type": "adaptive"}` in the Messages API), Claude can reason between one or several tool calls and keep that reasoning from turn to turn. Your application has to pass the thinking blocks back correctly, and they are required when you return tool results.

A block with no visible text still has to be returned. Send every block unchanged, including empty ones, by appending the full content of `response`, the result of `client.messages.create`:

```python
messages.append({"role": "assistant", "content": response.content})
```

Also note that a forced tool call skips thinking or returns an error.